Quiz cards on a language-learning site rearrange themselves as answers appear, and the "next" arrow is only a few pixels wide. A walkthrough agent fed nothing but pictures keeps hitting empty space.

For a page with a usable accessibility tree (its structured list of links, buttons and fields), the browser use tool (`browser_toolset_20260801`) on the Claude API works better with element references. `read_page` or `find` tags each element, and Claude targets a tag:

```json
{ "target": { "type": "ref", "ref": "ref_4" } }
```

A reference survives the layout shifts and reflows that make pixel coordinates fragile, and it reaches controls that are hard to click with a pointer. Claude, here `claude-sonnet-5-6`, uses both styles and switches according to what the page exposes. The prompt and the executor's output steer that choice, so the developer can ask for references and return tagged trees.